A consultant advises two clients: a small marketing shop on Claude Team, and a shipping company that runs the Claude desktop app through Amazon Bedrock. Both ask whether their security sensor can watch what Cowork does on employees' computers. As of November 5, 2026, endpoint detection and response (EDR) in Cowork, which runs an organization's sensor inside the local virtual machine, was in beta on macOS and Windows for Claude Team and Enterprise. It was also in beta for the Claude desktop app on Amazon Bedrock, Google Cloud Vertex AI, and Microsoft Foundry. Both clients' setups are on that list. Deployment is through MDM (device management) and applies to supported vendors, so the consultant still needs to check each client's EDR vendor in the Help Center.